The inbox-manager skill in Anthropic's Small Business plugin gives Claude a default for an email that it cannot classify. The message goes into "Needs you," the bucket for items the business owner must personally act on, and Claude is to say plainly that it was unsure. The triage rules explain the choice in one sentence: "Under-filing is cheap; over-filing loses a customer."